A product documentation generator has a backup model configured for requests that Claude declines. On one long manual the backup model steps in and then pauses before finishing. The developer's first idea is to put the backup's name in `model` for the follow-up request.

That change is a mistake when the request combines server-side fallback with Resumable Messages (beta, header `resumption-2026-10-08`). To resume a paused turn, the follow-up request keeps both `model` and `fallbacks` the same as before.

The right model still does the work, because the model that paused is the one that continues the turn. This holds even if the pausing model is the fallback model. The generator therefore needs no logic that rewrites `model` according to which model was writing at the pause.